Tomás is an IT administrator automating setup in a Go program. Each time a new group of settings is provisioned, the program should add a credential to it, and so far he has been assembling the HTTP request himself.

The Anthropic Go SDK has a typed beta method for creating a credential on a Claude Tag bundle: `client.Beta.Organization.ClaudeTag.Bundles.Credentials.New`. It takes a context, the ID of the bundle as the `bundleID` string, and a params value of type `anthropic.BetaOrganizationClaudeTagBundleCredentialNewParams`. The SDK sends POST to `/v1/organizations/claude_tag/bundles/{bundle_id}/credentials` and returns `*anthropic.BetaClaudeTagBundleCredential` plus an error.

```go
var params anthropic.BetaOrganizationClaudeTagBundleCredentialNewParams
// fill in params
credential, err := client.Beta.Organization.ClaudeTag.Bundles.Credentials.New(ctx, bundleID, params)
if err != nil {
	return err
}
```

In this snippet `client` is the SDK client, and `credential` holds the record that was created.